A vendor offers Ingrid's company a Model Context Protocol (MCP) server that draws interactive charts inside the chat. As the IT administrator, she hesitates: third-party HTML and JavaScript would run within the window her colleagues use all day, and she wants to know what that code can reach.

The charts are MCP Apps, interactive interfaces that MCP servers return for display in the conversation. They run in a sandboxed iframe, an embedded frame that isolates them from the host application. The sandbox prevents an app from doing four things:

- accessing the parent window's DOM
- reading the host's cookies or local storage
- navigating the parent page
- executing scripts in the parent context

The sandbox is designed to keep apps from escaping to access the host or user data. The vendor's app reaches the host only through the postMessage API.